**When to send work through the Message Batches API**

The Claude API offers an asynchronous route for Messages API requests: the Message Batches API, reached at `POST /v1/messages/batches`. A developer submits many requests together as one batch, the platform processes them in the background, and the developer collects the answers later. Requests handled this way cost 50% of standard prices.

The choice comes down to four questions.

*Does anyone need the answer right now?* Batch processing is asynchronous. Most batches finish within 1 hour, but the maximum is 24 hours, so the surrounding system has to tolerate a wait of up to a full day. An overnight job that summarizes support tickets fits that schedule. A chat window with a person waiting for a reply does not.

*How large is the job?* One batch holds up to 100,000 requests or 256 MB. A job of 250,000 short prompts exceeds the request limit and needs at least three batches. A job with fewer but very large requests can reach the 256 MB limit first.

*Which features do the requests use?* Most Messages API features carry over, including vision, tools and caching. A workload that describes images or supplies tool definitions can therefore move to a batch.

*When will the output be collected?* Results remain available for 29 days after the batch is created. The period counts from creation, not from completion, so a batch that takes the full 24 hours leaves about 28 days for retrieval.

A workload that can wait a day, fits the size limits or can be split, and gets collected inside the 29 days is a good candidate for the half-price route.